An old entry on one of Henrik's Salesforce opportunities gives a contract figure that was renegotiated months ago. Henrik, who installs commercial kitchens, wants the record to make sense to his new sales hire and asks how the correction would be stored.

For its notes check on Salesforce, the `crm-autopilot` skill in Anthropic's small-business plugin has Claude read the `Task` and `Event` records against the opportunity. These take the place of the notes that the same check reads on a HubSpot deal. When a clarification is needed, it is added as a new `Task` with `Status` = Completed, never as an edit to an existing record. The skill's rule for notes is "Append, don't rewrite history." Once Henrik approves, the opportunity holds both the old entry and a completed `Task` stating the current position.